An indie developer is writing a regression suite for a crossword-construction tool. Claude fills a grid by testing many candidate words against a dictionary function from one script. She calls the Claude API and wants a test group per model family.

The scripted testing is programmatic tool calling, in which Claude's code calls your tools within a code execution container. It runs on the Messages API with code execution tool version `code_execution_20260120` or later.

The Claude API lists 19 models for it, in five families:

- Three Claude Fable models: 5.2, 5.1, 5
- Four Claude Mythos models: 5.2, 5.1, 5, Preview
- Seven Claude Opus models: 5.6, 5.5, 5, 4.8, 4.7, 4.6, 4.5
- Four Claude Sonnet models: 5.6, 5.5, 5, 4.6
- One Claude Haiku model: 5.5

These counts are for the Claude API; other platforms list fewer Mythos models.